One designer at an agency is tired of signing in again so Claude can reach SharePoint, and asks Ben, the IT manager, to exempt Anthropic's addresses from the rule. Ben wants to know what else would change.

Excluding Anthropic's IP ranges from a Microsoft Entra Conditional Access policy lifts that policy for every request from those addresses. That covers all Microsoft 365 connector activity in Claude for all members, not just the designer. For a sign-in frequency policy, the connector's background requests are no longer subject to it, so a connection stays signed in until it expires after 90 days of inactivity.

If Ben would rather keep the periodic reconnects, he should leave the policy as it is. To check the effect of a change before making it, he can clone the policy in report-only mode first.